A high school science teacher is halfway through writing a set of instructions that teaches Claude how he plans labs. He wants to try it, tweak the wording and try again, then use it now and then for his own classes. A friend tells him that he needs to write code against the API.

Anthropic's "The Complete Guide to Building Skills for Claude" suggests otherwise. His instructions are a skill, and the guide names Claude.ai or Claude Code as the best surface for three use cases:

- End users interacting with skills directly
- Manual testing and iteration during development
- Individual, ad-hoc workflows

The teacher fits all three. The guide assigns the API to other cases: applications using skills programmatically, production deployments at scale, and automated pipelines and agent systems.